Anthropic's version of SWE-bench Pro, a software engineering benchmark, consists of 482 problems selected for compatibility with its evaluation harness. The Claude Opus 5.5 and Claude Sonnet 5.5 figures use 478 of them. Scores from this subset cannot be lined up with the public leaderboard. They also cannot be lined up with the SWE-bench Pro results in the Claude Opus 5.5 system card, because those were produced at `max` effort and on a different problem set.